Sofia leads a small team that produces supplier summaries with a lead Claude agent and its helpers. A colleague ran one trial with a sentence urging speed, saw it finish sooner, and proposed shipping the change that afternoon.

The Claude Cookbook's multi-agent latency notebook calls for two steps. Before acting on a faster arm, whether latency pressure (one time-matters sentence) or a latency budget (a target on the shared clock line), check that its answers are still good enough for the task. To measure the effect, run each arm several times on your own task and compare wall-clock times.

In the Python notebook, `run_team` returns both things she needs:

```python
result = await run_team(QUESTION, latency_pressure=True)
print(result["seconds"], result["answer"])
```

The notebook itself does not measure answer quality. It defaults to `claude-fable-5-1`, and the approach is not fully tested on Claude Opus 5 and earlier.